# Decision guide: which server handles what

Supporting workload authorization grants for Claude Managed Agents (beta, available by request) involves an OAuth authorization server and an MCP server. The grant is a JWT from Anthropic that identifies an agent. These questions place each piece of work.

**Where does the grant get inspected?** At the authorization server's token endpoint. The header identifies the token as a grant and points to its key: `{"alg": "ES256", "typ": "oauth-wag+jwt", "kid": "key-..."}`.

**When should that server fetch signing keys?** Only once the grant's `iss` matches a stored customer issuer, the Anthropic URL that identifies a customer organization. The server then reads `/.well-known/openid-configuration` under that URL, confirms that the `issuer` there is the same URL, and gets the keys from `jwks_uri`.

**Which claim identifies the agent?** Use `sub` together with `iss`. Anthropic builds `sub` from `tenant` and `agent_id`, as in `wimse://identity.anthropic.com/issuers/iss_abcdefghijklmnopqrstuv/agent/agent_011CYm1BLqPXpQRk5khsSXrs`.

**Can the agent's name serve instead?** No, `nickname` shouldn't be used for authorization. The customer sets it, it is truncated to 64 characters, and it can be absent. The customer also sets `scope`, which reflects the scope on their credential, and `aud_tenant`, your identifier for their account. Each appears only if the credential has it.

**What does the MCP server check?** It validates the access token that the authorization server issued, using the validation that it applies to every other access token.